**Where do command-line flags go when I run Claude Code through the Base Action? I want to say which tools it may use, and probably add more flags later.**

Flags for the Claude Code CLI go in the `claude_args` input of the Claude Code Base Action. The README's examples set the allowed tools with the `--allowedTools` flag, written on one line:

```yaml
claude_args: '--allowedTools "Bash(git:*),Read,Glob,Grep"'
```

When several flags are passed, the examples switch to a YAML `|` block and put one flag on each line:

```yaml
claude_args: |
  --allowedTools "Bash(git:*),Read,Glob,Grep"
  --max-turns 5
```

Either form sits under `with:` in a step that has `uses: anthropics/claude-code-base-action@beta`.